Cutting off a custom widget in Claude for iOS (beta; Pro, Max, Ultra) from Claude or a connected app takes effect immediately on the device in use. Other devices follow at the widget's next attempt to use the app or Claude, or when the Claude app is opened. Afterward the widget reads "Update in Claude," and its saved data is lost if a connected app was cut off. The switch to turn off is under "···" > "Permissions" with the widget open in Artifacts, plus "Pause widget and delete data" for connected apps. The web path is the title's menu, "Details," "Permissions."